Spotting a compromised agent takes more than a record of its actions. Observability provides that record through logs and traces, yet an organization must also know how the agent usually behaves and notice when it departs from that baseline. Doing so shifts security work from investigating after the fact toward detecting threats proactively. Anthropic's Zero Trust guide for AI agents gives this job, judging agent actions as normal or suspicious, to behavioral monitoring.